To let Claude work with crypto accounting data held in Breezing, a user needs an API key to paste on the connector's authorization page. That key is created under Company settings after signing in to Breezing. With the key in hand, the user adds the Breezing connector in Claude and enters it there. Further guidance is published at https://learn.breezing.io/mcp/introduction, the documentation address that Breezing gives for the connector.